The List Federation Rule Workspaces endpoint of the Claude API, which lists the workspaces where a federation rule is enabled, needs an OAuth access token with the `org:admin` scope. That token has two possible origins. One is a workload identity federation rule. The other is a login command:

```bash
ant auth login --scope org:admin
```

Admin API keys are not an accepted alternative to either.